# Decision guide: MCP servers and extensions in Claude Desktop

Claude Desktop, Anthropic's desktop app for Claude, works with servers built on MCP (Model Context Protocol), an open standard. Three related capabilities come up when people plan this kind of setup, and each answers a different need.

**You want to use an MCP server locally.** Claude Desktop can be used with local MCP servers. A developer or individual user who is trying one for the first time should begin with the Claude Help Center article "Getting Started with Local MCP Servers on Claude Desktop."

**You need to deploy enterprise-grade MCP servers.** The feature for this is desktop extensions. Claude Desktop supports them, and they can serve as the means of deploying enterprise-grade MCP servers. The matching article is "Deploying enterprise-grade MCP servers with desktop extensions."

**You want a list of permitted extensions.** An allowlist is a list of items that are allowed, and Claude Desktop has one for desktop extensions. It is something that gets enabled, and "Enabling and using the desktop extension allowlist" explains both turning it on and working with it.

These needs can overlap. A team might try a local MCP server first, later deploy enterprise-grade servers through desktop extensions, and also enable the allowlist. All three articles sit together in the Help Center under the heading "Desktop extensions," within the Claude Desktop collection.